A deputy general counsel wants a quick view of which grounds the company could raise against a subpoena's requests and how solid each one is.

Claude's subpoena-triage skill, from the litigation-legal plugin in Anthropic's claude-for-legal repository, gives her that as a table in the triage memo:

```markdown
| Objection | Legal basis | Applies to | Strength | SME verified? |
|---|---|---|---|---|
| Relevance | [rule] | [categories] | [strong/reasonable/weak] | [ ] |
| Burden | [rule] | [categories] | | [ ] |
| Privilege | A/C, WP | [all producing docs] | strong (always) | [ ] |
| Duplicative | [rule/doctrine] | [if applicable] | | [ ] |
| [other] | | | | [ ] |
```

A/C is attorney-client and WP is work product; that row comes pre-rated "strong (always)". Even so, every row, privilege included, requires `[SME VERIFY]`, an expert check of jurisdiction, rule currency and waiver risk, before she asserts it in writing.